**I assumed the Claude API quietly discards thinking blocks that don't match the history anymore. Why is my Claude Fable 5.1 request failing instead?**

Discarding is not the default. Claude Fable 5.1 has preserved thinking, meaning the API verifies that each replayed `thinking` block matches the system prompt, tools and earlier messages it was produced under. When the check is enforced and finds a mismatch, the default outcome is a 400 error. The behavior you had in mind is called `drop_block`, and you must opt in to it. With `drop_block`, the reasoning after the edit point is lost and the mismatch doesn't fail the request. Opting in leaves the edit in place, so find what your code changes between requests.